**`bedrock` and `bedrock_mantle`: two modules for one cloud (Rust)**

`bedrock` and `bedrock_mantle` are the two Amazon Bedrock modules under `anthropic::platforms` in the Claude API Rust SDK. They are not interchangeable for every model. When a model is served only on `bedrock-runtime`, the `bedrock` module is required and `bedrock_mantle` is the wrong choice. Claude Opus 5.6 is such a model. Setup details for each module are in the installed crate's source, at `src/platforms/<module>/mod.rs`.